The `HttpRequest` builder in the Claude API Java SDK release for API version `2026-10-21` takes its base URL through `baseUrl(String)`. Two v2 ways of calling it are gone: the `baseUrl(Optional<String>)` form has been removed, and `null` is no longer an accepted argument to the `String` form. Code that builds requests itself passes an actual URL string.

```java
HttpRequest request = HttpRequest.builder()
    .method(HttpMethod.GET)
    .baseUrl("https://api.anthropic.com")
    .build();
```